Four SDK languages call for a code change when moving off a version in which every Claude Managed Agents built-in tool used one common config type: Go, Java, C# and PHP. There, the agent toolset's `configs` list of per-tool overrides is a union, so each entry has to be created from its own tool's type. For `web_fetch` that type is `BetaManagedAgentsWebFetchToolConfigParams`, shown here in PHP and then C#.

```php
BetaManagedAgentsWebFetchToolConfigParams::with(enabled: false)
```

```csharp
new BetaManagedAgentsWebFetchToolConfigParams { Enabled = false }
```